**As a test I cut the network halfway through a streamed Claude API response, and my Python `except anthropic.APIConnectionError` branch never ran. What am I missing?**

A mid-stream disconnect is its own failure mode. No error event arrives when the connection drops, and the usual connection branch, `anthropic.APIConnectionError` in Python, might not catch the resulting error. Look up the SDK's error types to find what does.

Plan for three situations in total. If the request fails before the stream starts, you get the ordinary SDK errors, caught by error code, HTTP status or connection failure. If the API sends an error event after the stream starts, Python raises `anthropic.APIStatusError`, and you check `e.type`. The dropped connection in your test is the third situation, and handlers written for the first two may not cover it.